**Which log shows configuration changes and which shows key use**

A developer maintains an admin dashboard for a publishing house that uses Claude Platform with its own encryption key. She reads the Compliance API Activity Feed and finds an entry from the day the key setup changed, yet nothing for the key's everyday use. She suspects her import job is dropping events.

The job is probably fine, since the feed behaves that way by design. With customer-managed encryption keys (CMEK), a key in your key management service wraps and unwraps the data keys that encrypt stored data. Changes to the CMEK configuration appear in the Compliance API Activity Feed. Key operations do not.

A full picture takes two inputs. She keeps the Activity Feed for configuration changes and adds her cloud's audit log, which can record every operation Anthropic performs with the key. Some setups require turning that logging on.